A novel medical device needs precedents, and earlier FDA De Novo grants supply them. Each relevant grant can show why a low-moderate risk determination was made, whether the device was placed in Class I or II, which special controls were imposed on a Class II device, and what study designs and sample sizes served as required clinical evidence. Claude gathers these items with the DEN number and device name after searching the De Novo Database by device type or similar mechanism. In the clinical-trial-protocol skill from anthropics/healthcare, this procedure is Step 2A.3c, the De Novo Research Track.